# How to Import an Existing Bedrock Agent into Terraform

A Managed Agents agent that already exists on Amazon Bedrock can be imported into the `anthropic_beta_bedrock_agent` resource of the Anthropic Terraform provider. The provider is beta pre-release software, and breaking changes may require updates to your configuration.

**Step 1: Write the resource block.** The required attributes are `execution_identity`, `model` and `name`.

```terraform
resource "anthropic_beta_bedrock_agent" "example_beta_bedrock_agent" {
  execution_identity = {
    aws_role = { role_arn = "arn:aws:iam::111122223333:role/ExampleAgentRole" }
  }
  model = { id = "us.anthropic.claude-sonnet-5-5" }
  name  = "My First Agent"
}
```

Take care with `execution_identity`, which cannot be updated in place: changing it destroys and re-creates the resource.

**Step 2: Run the import.** The `terraform import` command takes the resource address followed by the agent ID. Put the ID of your agent where `<agent_id>` appears.

```shell
terraform import anthropic_beta_bedrock_agent.example_beta_bedrock_agent '<agent_id>'
```

**Step 3: Treat `created_by` as data to read.** The four nested attributes of `created_by` are read-only, so you do not set them. They are `iam_user_actor`, `person_actor`, `role_actor` and `root_user_actor`.

For an IAM role, look at `created_by.role_actor`. It has two read-only strings: `arn` gives the role's ARN, and `role_id` gives the role's unique ID. For the root user, look at `created_by.root_user_actor`, where the read-only string `arn`, the root user's ARN, is the sole field. No ID field accompanies it.